**Code quality items on networking, reuse and return types (mcp-builder)**

The "Code Quality" group in the checklist of Anthropic's mcp-builder Node/TypeScript guide includes three items about how a Model Context Protocol (MCP) server's code behaves and is organized. All network operations handle timeouts and connection errors gracefully. Common functionality is extracted into reusable functions. Return types are consistent across similar operations. The guide covers v1 of `@modelcontextprotocol/sdk`, the TypeScript SDK, and should be used only for projects that already depend on v1.